**The `VectorDB` class**

`VectorDB` is a simple Python class in the Claude Cookbook classification guide that handles embedding storage and similarity search with VoyageAI's embedding models. Its constructor creates a `voyageai.Client`, falling back to the `VOYAGE_API_KEY` environment variable when no key is passed. It keeps embeddings, metadata, and a query cache, and sets its database path to `./data/vector_db.pkl`.

```python
class VectorDB:
    def __init__(self, api_key=None):
        if api_key is None:
            api_key = os.getenv("VOYAGE_API_KEY")
        self.client = voyageai.Client(api_key=api_key)
        self.embeddings = []
        self.metadata = []
        self.query_cache = {}
        self.db_path = "./data/vector_db.pkl"
```